Controlling how a failed tool call is described to Claude from Java takes a try/catch inside the tool's function, with the catch branch returning the content you want sent. An exception left uncaught is picked up for you and converted to a tool result marked `is_error: true`. No interception step currently exists between that conversion and the request to Claude. The component that behaves this way is the tool runner (beta) in Anthropic's Java SDK, which automates the tool-calling loop.